A ranked table of decision-maker leads, each scored for fit against an ideal customer profile (ICP), is what one Apollo.io workflow in Claude Code and Cowork delivers. The user writes the ICP in plain English. Matching companies are then found and their firmographic data is bulk-enriched, decision makers are located, and bulk enrichment reveals contact info. The Apollo plugin runs this pipeline with its `/apollo:prospect` skill.